`user_input` is the simplest key in `url_sources`, the parameter that restricts where the Claude API's web fetch tool may take URLs from. Its `type` is either `"all"` or `"none"`, so URLs in user messages are accepted or rejected as a whole. The other two keys, `client_tool_results` and `server_tool_results`, take those same two values and additionally accept an `"only"` or `"except"` filter that names particular tools.

```json
"url_sources": {
  "user_input": { "type": "none" }
}
```